**What can Claude actually do once GitLab is hooked up to Claude Tag?**

*Our team lives in GitLab. Before I ask our admin to set this up, I'd like to know what we'd get out of it.*

With the GitLab connector in place, Claude in Claude Tag can read and search your projects, manage issues, leave comments on merge requests, and check the status of pipelines. All of this goes through the GitLab REST API, using the one access token that the connector holds.

The connector is API-only, which sets a limit. Its token authenticates API calls and does not authenticate git, so cloning a private project or pushing to any project over HTTPS will fail even after your admin connects it.